When a school administrator scraps a draft timetable, the scheduling app should clear away two helper agents. One is paused, waiting for approval of a tool call. The other is still busy shuffling classrooms, and it refuses to go.

Each helper is a session thread in Claude Managed Agents (beta), and clearing one means archiving it. Only an `idle` thread can be archived. The paused helper, waiting on `requires_action`, counts as idle, so the app archives it directly. The busy one is running and needs a `user.interrupt` event first. In Python:

```python
client.beta.sessions.events.send(
    session.id,
    events=[{"type": "user.interrupt", "session_thread_id": thread.id}],
)
archived = client.beta.sessions.threads.archive(thread.id, session_id=session.id)
print(archived.status, archived.archived_at)
```

Keep `session_thread_id` in the event. Without it, the interrupt reaches every non-archived thread in the session, the primary thread included.